**Timeline: one project, phase by phase, in the Claude Fable 5 field guide**

"A field guide to Claude Fable 5: Finding your unknowns" (claude.com, July 6, 2026) arranges its author's working patterns by phase. Each pattern serves to uncover unknowns, the author's word for the difference between what Claude is given and the real constraints of the work. The author said Claude Fable was the first model where their own ability to clarify its unknowns was the bottleneck on the quality of the work.

**Phase 1: pre-implementation.** Five patterns belong here: the blind spot pass, brainstorms and prototypes, interviews, references, and the implementation plan.

*Opening a session.* The author starts almost every coding session by exploring or brainstorming, in order to define the project's scope and keep it from being too narrow or too wide. In the author's experience, described in this article on Fable 5, Claude often finds high-value approaches that the author would have missed, and it sometimes misses the forest for the trees.

*After brainstorming.* Unknowns likely remain, so the author asks Claude to conduct an interview about them and about any ambiguities, and advises supplying context about the problem to guide the questions. The example prompt reads: "Interview me one question at a time about anything ambiguous, prioritize questions where my answer would change the architecture."

**Phase 2: during implementation.** The single pattern here is implementation notes. Discovery continues at this stage because, as the author warned, planning ahead isn't always enough. Unknowns can appear deep in implementation, or they can indicate that the problem calls for a different solution altogether.

**Phase 3: post-implementation.** Two patterns close the list: pitches and explainers, and quizzes.